**Disabling a federation rule**

Disabling the federation rule is the action to take if a Microsoft Entra token used with Anthropic's Workload Identity Federation leaks. The rule is the record that matches an Entra token's claims and maps it to an Anthropic service account for the Claude API. A separate, preventive control sits inside the rule: a tight match on `oid`, the claim holding the managed identity's object ID, restricts which identities are able to exchange a token at all.